**Q: Rewriting a PHP Claude integration in Java. The exception names look identical, so can I copy them across?**

Six of them copy over unchanged. The Anthropic Java and PHP SDKs both use `BadRequestException` (400), `PermissionDeniedException` (403), `NotFoundException` (404), `UnprocessableEntityException` (422), `RateLimitException` (429) and `InternalServerException` (status 500 or higher).

Two need renaming. For a 401, PHP's `AuthenticationException` becomes `UnauthorizedException` in Java. For a network failure, PHP's `APIConnectionException` becomes `AnthropicIoException`, spelled with a lowercase "o" in `Io`.

The location changes as well, from the `Anthropic\Core\Exceptions\` namespace in PHP to the `com.anthropic.errors` package in Java. Also update the fallback at the end of the chain: a PHP chain ends with `APIStatusException`, and a Java chain ends with `AnthropicServiceException`.